Conversation history can come along when an existing customer moves to the desktop application, because an in-app import carries it over. Agencies distribute the application through their standard MDM (mobile device management) platforms. The application in question is the desktop application of Claude for Government, Anthropic's platform for federal and state agencies.